**Q: I'm playing with raw audio in a Zoom Video SDK bot on Linux, and it looks like only one of the audio callbacks in the Zoom plugin's example comes with a user object. Am I reading that correctly?**

You are. In the session-join example of the Zoom plugin (anthropics/knowledge-work-plugins), the `BotDelegate` callback class labels two methods "Audio raw data (optional)":

```cpp
virtual void onMixedAudioRawDataReceived(AudioRawData* data_) override;
virtual void onOneWayAudioRawDataReceived(AudioRawData* data_,
                                         IZoomVideoSDKUser* pUser) override;
```

`onMixedAudioRawDataReceived` receives only an `AudioRawData*`, while `onOneWayAudioRawDataReceived` also receives an `IZoomVideoSDKUser*`. A third method, `onShareAudioRawDataReceived(AudioRawData*)`, is not in the optional group and appears only as an empty stub. The header also repeats the mixed and one-way methods with empty bodies in its list of stubs.